**Nested attributes of `state.disabled.reason`**

In the Anthropic Terraform provider (public beta), `state.disabled.reason` belongs to the `anthropic_beta_telemetry_destination` resource, which manages an OpenTelemetry destination, meaning an OTLP/HTTP endpoint that receives exported spans. The attribute says whether a caller or the API disabled the destination, and why when the API did. It holds four nested attributes, `caller`, `invalid_address`, `redirect` and `sustained_failure`, and all of them are read-only. Their full paths are:

```
state.disabled.reason.caller
state.disabled.reason.invalid_address
state.disabled.reason.redirect
state.disabled.reason.sustained_failure
```